A profile in the Claude Platform `ant` CLI can name one workspace in its config while its stored token is still scoped to another. The config (`configs/<profile>.json`) and the credentials (`credentials/<profile>.json`) are separate files. This mismatch arises after a developer writes `workspace_id` with `ant profile set`, which records the target workspace but leaves credentials that were already issued bound as they were:

```bash
ant profile set workspace_id wrkspc_01... --profile work
```

Running `ant auth login` again under the profile mints a token for the new workspace.